**Q: Our MCP server shares a port with an internal service that trusts anything coming from our network. Can I still allow that port for workload authorization grants?**

Don't. An operator of self-hosted Claude Managed Agents must never allow a port where a service trusts requests from the operator's network, since anyone who can save an agent or start a session can direct MCP requests to any path there. Before allowing hosts for this beta feature, get both the authorization server's owner and the MCP server's owner to confirm that no port needed for grants has such a service. If either one can't confirm, stop: the standard setup steps don't cover your case. The documentation in your release's archive describes other ways to protect that service.